`GET /v1/compliance/apps/sessions/remote` returns metadata for remote sessions, such as Cowork sessions in the cloud and Claude Tag sessions. Its companion, `GET /v1/compliance/apps/sessions/remote/{session_id}/messages`, returns the transcript of a single session. These two Compliance API endpoints work only for Claude Enterprise organizations and need a Compliance Access Key carrying the `read:compliance_user_data` scope. Every call to either one is charged to two limits: the shared Compliance API rate limit and a second request budget that applies specifically to these endpoints.